When a Claude Code plugin is hosted online as a `.zip` archive and is wanted for a single session only, the `claude` command can fetch it at launch instead of installing it. The flag is `--plugin-url`. Several archives can be given as space-separated URLs inside one pair of quotes, or by using the flag once per URL:

```bash
claude --plugin-url https://example.com/a.zip --plugin-url https://example.com/b.zip
```